Large screen captures are worth compressing before they go back to Claude, since doing so can improve performance. Two formats are suitable for the image itself, PNG and JPEG, and either is sent base64-encoded. Context that helps describe the capture, for example when it was taken or what state the display was in, should be included as metadata. An application follows these practices when it returns screenshots to the computer use tool, the Claude API tool for controlling a desktop environment.